The linking organization is the Anthropic organization you're signed in to when you link a cloud account in the Verification Portal, and the right one follows from your purpose:

- **A program:** the organization that has the program or is applying for it
- **Sending user profile IDs:** the organization that creates your user profiles
- **Both, from two organizations:** ask your account team which to use